**I'm building a little admin table of the files we've stored with the Claude Files API. I tried reading `f.name` and `f.size` while listing in TypeScript, but I was guessing. Which property names should I use?**

Use `id`, `filename` and `size_bytes`. On each file object that `client.files.list()` yields in the Anthropic TypeScript SDK, `id` is the file ID, `filename` is the file's name, and `size_bytes` is its size measured in bytes.

```typescript
import Anthropic from "@anthropic-ai/sdk";

const client = new Anthropic();
const rows = [];

for await (const f of client.files.list()) {
  rows.push([f.id, f.filename, f.size_bytes]);
}
```

The `id` column is the value you pass to `retrieveMetadata`, `delete` or `download` when someone acts on a row. This code needs SDK 0.119.0 or later, without a beta header.